An "email me this chat" button on a tool rental shop's site crashes whenever the conversation included a price lookup. The export code assumes every saved message is a string and meets a list.

The shop's bot follows Anthropic's example support chatbot (Anthropic Python SDK, `claude-opus-5-6`), which saves assistant turns in two forms. A turn in which Claude requests a tool is stored whole, as the `response_message.content` list. A reply meant for the customer is stored as `response_text`, the plain string from the first text block.

```python
messages.append({"role": "assistant", "content": response_message.content})  # tool request
messages.append({"role": "assistant", "content": response_text})  # customer reply
```

The example's Streamlit interface uses that difference to skip tool use blocks: it displays a message only when `isinstance(message["content"], str)` is true. The export code can apply the same test.